**If I can't swap the system prompt when my Claude router changes models, where do model-specific instructions go?**

Append them to `messages` as a `role: "system"` message, and say in the text that these instructions replace the last model's. Appending leaves earlier content untouched, so existing `thinking` blocks stay valid on the Claude API. Use the same channel for anything else that must change mid-conversation.

Watch for switches that happen inside a tool loop. Claude Sonnet 5.5 can ignore such messages there, so for those routes put every model's instructions, each labeled with its model, into the shared top-level `system` prompt from the start. Also check that the target accepts mid-conversation system messages at all; Claude Sonnet 5, for example, does not.